# Lifetime of the `"drop_block"` setting

`prefix_mismatch_behavior: "drop_block"`, which has the Claude API drop thinking blocks that fail the prefix check, lasts for exactly one request. Nothing is stored between calls, so every later request in the affected conversation must carry it under `thinking.block_binding`, together with the beta header `thinking-binding-controls-2026-08-01`. Persist it alongside any saved conversation too, since the stored history holds the change even after the code is repaired. When the invalid blocks have left the history, you can stop sending it. This applies to preserved-thinking models such as `claude-mythos-5-1`.